**Q: Growth-pulse auto-posts to Slack after each run, yes?**

No. The growth-pulse skill in Anthropic's Small Business plugin tells Claude to present the growth report first and then offer, once, to save it as a file or post it to Slack. Posting to Slack is an outward write, so it happens only when the owner gives an explicit yes; the offer itself serves as the approval gate. On a yes, Claude is to carry it out. If the owner says no or doesn't respond, the instruction is to move on and not ask twice.